Given a loosely defined request, Claude Fable 5 can overplan. A few prompt sentences address this. The opening one is "When you have enough information to act, act." For moments when the model is comparing alternatives, the prompt adds "If you are weighing a choice, give a recommendation, not an exhaustive survey." Its last sentence marks a boundary by saying that none of this applies to thinking blocks. Together these lines belong to the anti-overplanning prompt for Claude Fable 5.